**Fallback credit model IDs**

Fallback credit (beta header `fallback-credit-2026-07-01`) lets a retry redeem the token from a Claude refusal. It supports these models:

| Family | Model IDs |
|---|---|
| Fable | `claude-fable-5-2`, `claude-fable-5-1`, `claude-fable-5` |
| Mythos | `claude-mythos-5-2`, `claude-mythos-5-1` |
| Opus | `claude-opus-5-6`, `claude-opus-5-5`, `claude-opus-5` |
| Sonnet | `claude-sonnet-5-6`, `claude-sonnet-5-5` |

The retry's model must additionally be a permitted fallback model for the refusal in question.